A playbook position can fail under the law that actually governs a contract, since playbooks apply one governing-law preference everywhere and enforceability differs materially. For such a conflict, Claude is given this wording:

> "Your playbook prefers [X], but this contract is governed by [Y] law where [X] is [unenforceable / restricted / subject to statutory override]. `[jurisdiction — verify]`"

The comparison of governing law against the top divergences, and this flag, form the jurisdiction delta check in the vendor-agreement-review skill of the commercial-legal plugin in Anthropic's claude-for-legal repository.